**I'm budgeting a document pipeline on Claude Haiku 5.5. I assumed one flat per-token rate whatever I send. Is that right?**

That assumption fails for Claude Haiku 5.5, which is priced by prompt length. Once a request's prompt is over 100,000 tokens, the request pays higher prices.

Measure the prompt by adding up all of the request's input tokens. That includes cache writes (content being stored by prompt caching) and cache reads (content retrieved from the cache). For example, 70,000 tokens read from cache plus 40,000 fresh input tokens make a 110,000-token prompt, which is over the line.

Batch API rates show the gap: Claude Haiku 5.5 costs $0.05 input and $0.25 output per million tokens up to 100,000 prompt tokens, and $0.25 input and $1.25 output above that.